A lab technician is about to run heat and protease tests on small proteins designed from scratch, and he wants to know what results are usual for this class of molecule.

According to the thresholds reference of Anthropic's binder-gauntlet skill, de novo miniproteins typically have a melting temperature (Tm) above 70 °C, and many exceed 90 °C. They typically resist trypsin and last weeks at room temperature. A design of his that melted at 55 °C would sit below the typical range.

The reference draws on four studies. Rocklin et al. (Science 2017) tested more than 15,000 designs for protease stability by display. Tsuboyama et al. (Nature 2023) made 776,298 stability measurements on domains of 40–72 amino acids. Chevalier et al. (Nature 2017) and Cao et al. (Science 2020) are also cited.